**Q: I'm in-house and about to set up Anthropic's litigation-legal plugin. There's a part of the setup called "Landscape." What does it ask?**

In the litigation-legal plugin of Anthropic's claude-for-legal GitHub repository, the `/cold-start-interview` skill is the setup interview that writes your practice profile. Its in-house path includes "Pillar 2 — Landscape", which gathers litigation-specific context in seven topics:

- business context, as one paragraph on what the company does and why it gets sued
- dispute patterns (matter types, frequency, posture)
- frequent adversaries
- outside counsel bench
- frequent fora
- document storage
- conflicts clearance

General company facts such as industry and headcount are not part of Landscape. They belong to the company profile in Pillar 0.